Two different Pass@10 numbers, 92.31% and 93.21%, appeared for the same retrieval method in the Claude Cookbook's contextual retrieval guide of September 13, 2024. The evaluation run printed 92.31%, while the surrounding text cited 93.21%. That run, over 248 queries about codebases, also printed 88.86% at k=5 and 95.23% at k=20, where Pass@k tracks whether the golden (correct) chunk lands in the top k results. The method under test was Contextual BM25 hybrid search, which pairs contextual embeddings with BM25 in Elasticsearch.